**Log line: `Every session on this runner goes through the agent proxy at`**

This message appears in the startup log of a Claude Code self-hosted runner, followed by an address. The runner writes it when the address of the self-hosted Agent Proxy, a public beta feature, is set on it. That address has the form `https://<proxy-host>:8443` and comes from either the `--agent-proxy-url` flag or the `SELF_HOSTED_RUNNER_AGENT_PROXY_URL` environment variable.